Test requests that contain no sensitive data are the only requests to send while you wait for a workspace to start using the bucket you selected. Before the selection applies, Anthropic-managed storage might hold the workspace's Sealed Safety Data in place of your bucket. The rule covers any workspace where Enterprise Frontier Safeguards (EFS), a beta feature, has just been turned on for Claude Models on Google Cloud (Anthropic managed), and it holds until the bucket selection takes effect.